**Do members drop to the previous version when a scan fails?**

*I assumed Claude Enterprise serves the last good plugin version if the current one gets flagged. True?*

False. With content scanning on, a withheld plugin is simply unavailable to members, and no earlier version takes its place. The scan withholds it when the served version's `content_scan` is `processing`, `completed` with `fail` or `unknown`, or `errored` for a `reason` other than `scan_unavailable`. To serve an earlier version of an organization-owned plugin, choose it yourself with `POST /v1/organizations/plugins/{plugin_id}` in the Plugins API, which pins the plugin permanently.

A clean result doesn't guarantee access either. After `pass` or `warn`, the plugin's installation settings must still make it available to the member; at `not_available` it stays hidden.